The `instructions` field steers what a Claude Managed Agents dream synthesizes when it rebuilds a memory store from past sessions. It is optional, appears as `Instructions` in C# and Go, and takes effect across the whole pipeline: which material gets a close reading, what is merged or dropped, and how the output store is structured. Good uses are high-level ones, namely focus areas, content to keep unchanged, and conventions for the entire store. Dreams are a research preview on the Claude API.